Not every team hands refusals to server-side fallback, the beta feature that retries a refused request on another model. A team may catch a Claude Opus 5.6 refusal itself and send the request again to Claude Opus 4.8, Claude Opus 5, or Claude Opus 5.5. Whichever of those three models the hand-written retry targets, the beta feature called fallback credit applies to it.